In Claude's Message Batches, `prefix_mismatch_behavior` determines whether a thinking block that fails the prefix check fails its item. A block fails that check when content before it changed after Claude produced it, or when a thinking block between others was left out or moved. An item that sets `"error"` then resolves as `errored`. An item that omits the setting never receives the 400 error "The block is bound to a different conversation". The field sits in the item's `params.thinking.block_binding`, is part of the `thinking-binding-controls-2026-08-01` beta, and concerns models with preserved thinking, such as `claude-haiku-5-5`.